`policy-diff`, a skill from the regulatory-legal plugin in Anthropic's claude-for-legal repository, branches on the type of regulatory input it is given. Its gap branch is the one that produces the full per-requirement analysis, and it applies only to a final rule or NPRM (notice of proposed rulemaking) with at least one gap against the target policy. In the skill's words, "The detailed diff format is for diffs that actually find gaps."